**Addressing a beta skill version in the Python SDK**

A skill version in the beta Skills namespace lost its Unix-timestamp `version` field on 2026-08-27, in version 1.2.0 of the Anthropic Python SDK. From then on, a `BetaSkillVersion` was addressed by an `id` of the form `skver_…`. The Skill object, `BetaSkill`, had two fields renamed in that release: `latest_version` turned into `latest_version_id`, and `display_title`, both as a field and as the `create()` keyword, turned into `display_name`.

```python
skill_version.id  # a BetaSkillVersion id, in the form skver_…
```